# Troubleshooting: Moving to MCP Specification 2026-07-28 While Older Servers Remain

These entries concern Model Context Protocol (MCP) clients and servers being upgraded to version 2026-07-28.

**The client rejects successful replies because `resultType` is missing.**
The `resultType` string in a `result` object states what kind of result it is, but servers on earlier protocol versions do not send it. Change the client's validation: an absent `resultType` MUST be treated as `"complete"`, the value that marks a finished request with final content.

**An older server returns `-32002`.**
In version 2025-11-25 and earlier, this code meant resource not found. Clients SHOULD keep accepting it from servers that implement those versions.

**The upgraded server still sends `-32002` or `-32042`.**
Both MUST NOT be emitted under 2026-07-28. Replace `-32002` with `-32602`. The code `-32042` meant URL elicitation required and existed in 2025-11-25 only. Neither number becomes free, since codes from earlier versions stay reserved and will not be reused.

**A reply carries a code such as `-32005`, and its meaning is unclear.**
The span `-32000` to `-32019` is a legacy sub-range filled by implementations before MCP introduced its allocation policy. Apart from `-32002`, a receiver MUST NOT assume any specific meaning for these numbers. New implementations SHOULD NOT use the sub-range, and new codes MUST NOT be allocated in it.

**The code depends on sampling, root directory lists or logging.**
All three are deprecated in 2026-07-28, the first two as client features and logging as a utility. Elicitation continues as a client feature, and argument completion and pagination continue as utilities.